**Sandboxing a single project in Claude Code**

To limit Claude's shell commands in one project only, you need a setting scoped to the folder where Claude Code was started, or to the git repository holding that folder. Typing `/sandbox` in Claude Code provides exactly that scope for Bash sandboxing. Whichever sandbox mode you choose there ends up stored in `.claude/settings.local.json` inside the project.